A system card, in the case of Claude Fable 5 and Claude Mythos 5, is Anthropic's write-up of two subjects: safety evaluations and deployment decisions. Both subjects are treated for both models, so the card applies to Claude Fable 5 (model ID `claude-fable-5` on the Claude API) as well as to Claude Mythos 5, which only organizations verified through Anthropic's verification programs can use. Readers can open it at https://www.anthropic.com/claude-fable-5-mythos-5-system-card.